An executive assistant has carefully tuned how the AI helper behaves in Word, Excel, and Outlook on her Windows desktop. She copied her preferences from Word into a note and assumes that this covers all three programs.

It covers one. In Claude for M365, each Office app keeps its own Instructions, and a Microsoft 365 update on Windows can leave those fields empty. To be able to enter them again, she does the following:

1. In each app that she uses, she opens **⋮ > Settings**.
2. She copies the text under **Instructions** into a document.
3. In Outlook, she also copies the text under **Writing style**.

The copy matters even if IT later restores the earlier store, because that restore brings back chat history and uploaded skills but not settings.